**View memory files (Claude Tag)**

**View memory files** is a menu item that lets you review what Claude Tag has saved for a workspace, or for a channel that has memory of its own. To use it, open the workspace's or channel's page from the **Channels** tab under **Claude's access**, then choose **View memory files** from that page's **⋯** menu. The item is usable only if the menu lists it.